**Our AWS bill shows all Bedrock usage from Claude apps gateway as coming from one identity. Can we break it down?**

Yes. The single identity appears because Claude apps gateway signs each Amazon Bedrock request with its own principal: the task role on ECS, or the IRSA role on EKS. By default AWS therefore attributes everyone's spend to that one IAM principal.

Two methods split the spend inside AWS's own billing data:

- **By developer:** set `assume_role` on the Bedrock upstream, so each person's requests are signed under a role session named after their email. This needs a gateway running Claude Code v2.1.281 or later.
- **By team:** create Bedrock application inference profiles, one per team and model, each tagged with the team.

You don't have to pick one, since the two methods work together.